Amara builds the internal status board for a university research lab. She plans a green light and a red light for each stored secret's health check, then pauses: are there really only two possible answers?

There are three. In the beta Claude API for vaults, the type `BetaManagedAgentsCredentialValidationStatus` holds the overall verdict of a credential validation probe, the check run against a vault credential. Its value is one of these strings:

```
"valid" or "invalid" or "unknown"
```

A two-light board would have no place for `"unknown"`. Amara therefore adds a third state and maps each string to its own indicator, so that an `"unknown"` verdict is displayed as its own result and is not folded into `"valid"` or `"invalid"`.